Before anything is written to an Amazon listing, one skill in the Amazon Selling Partner plugin for Claude serves as a compliance gate. It works out which Amazon listing and regulatory requirements apply, and the plugin's marketplace page lists FDA, EPA, CPSC, FCC, FTC, disclosures, GTIN and category gating as the requirements in view. The skill, part of a plugin currently in beta, is called `listing-compliance`.